# Getting Started with the Anthropic Go SDK

The Anthropic Go SDK is a library that lets Go applications call the Claude API. It supports context-based cancellation and is configured through functional options. Check your toolchain first, because the library needs Go 1.25 or newer.

**Step 1: add the module.**

```bash
go get github.com/anthropics/anthropic-sdk-go/v2
```

**Step 2: import two packages.** The main import path ends in `/v2`, yet the package is referred to in code as `anthropic`. Client options live in the `option` subpackage.

**Step 3: create a client, send a message and print the reply.**

```go
package main

import (
	"context"
	"fmt"

	"github.com/anthropics/anthropic-sdk-go/v2"
	"github.com/anthropics/anthropic-sdk-go/v2/option"
)

func main() {
	client := anthropic.NewClient(
		option.WithAPIKey("my-anthropic-api-key"),
	)
	message, err := client.Messages.New(context.TODO(), anthropic.MessageNewParams{
		MaxTokens: 1024,
		Messages: []anthropic.MessageParam{
			anthropic.NewUserMessage(anthropic.NewTextBlock("What is a quaternion?")),
		},
		Model: anthropic.ModelClaudeOpus5_6,
	})
	if err != nil {
		panic(err.Error())
	}
	for _, block := range message.Content {
		if textBlock, ok := block.AsAny().(anthropic.TextBlock); ok {
			fmt.Println(textBlock.Text)
		}
	}
}
```

`option.WithAPIKey` supplies the key explicitly. Leave it out, writing just `anthropic.NewClient()`, and the SDK falls back to `os.LookupEnv("ANTHROPIC_API_KEY")`.

`client.Messages.New` takes a context as its first argument and an `anthropic.MessageNewParams` struct as its second. It hands back two values, the message and an error.

The reply arrives as a list of content blocks in `message.Content`. Calling `.AsAny()` on a block yields its concrete variant, and the type assertion to `anthropic.TextBlock` picks out the blocks that carry a `Text` field to print. When a response may hold several kinds of block, a type switch on `block.AsAny().(type)` separates cases such as `anthropic.TextBlock` and `anthropic.ToolUseBlock`.